# Worked example: a first eval suite for a formatter plugin

Priya maintains a Claude Code plugin called `formatter` and wants scored evidence of what it adds. Both commands she uses, `claude plugin eval init` and `claude plugin eval`, require Claude Code v2.1.269 or later.

She starts in the plugin's root folder, where `.claude-plugin/plugin.json` lives. For a skill, the root would be the folder holding `SKILL.md`. She wants her cases in `checks`, so she overrides the default location, which is the manifest's `experimental.evals` or else `evals`:

```bash
claude plugin eval init --eval-dir checks
```

Because she is in a terminal, an interactive Claude Code session opens. Claude reads the plugin, asks what it should do well, suggests cases and graders, and writes the case files. It then runs the cases and reviews the grades with her, to confirm that the graders score as she would.

Her cases need to change files and run shell commands. Those tools lie beyond the read-only set, so she grants them with `--allow-tools`:

```bash
claude plugin eval . --eval-dir checks --allow-tools Bash Write Edit \
  --no-publish --json results.json
```

If the cases called the plugin's MCP server, she would add a pattern of the form `"mcp__plugin_<plugin>_<server>__*"`.

Claude Code runs every case several times in an isolated session with `formatter` loaded and, by default, also without it, so the report shows the difference. `--json results.json` writes the result document to that file, whereas `--json` with no path prints it to stdout. `--no-publish` keeps the HTML report on her machine.